**Q: Setting up an AWS SigV4 custom connector in Claude Tag. What hostname shapes work? Bucket-name hosts? ECR?**

Both work. Agent Proxy, which signs outbound requests with your stored AWS credential, accepts these regional forms:

- The standard pattern, `service.region.amazonaws.com`.
- S3 virtual-hosted-style endpoints such as `my-bucket.s3.us-east-1.amazonaws.com`.
- Hosts with extra parts ahead of the service name, provided the region is the final part before `amazonaws.com`. The Amazon ECR API host `api.ecr.us-east-1.amazonaws.com` qualifies, and so does the host of an API Gateway invoke URL, like `abc123.execute-api.us-east-1.amazonaws.com`.

It also signs region-less hosts for S3 and a fixed set of services, such as `iam.amazonaws.com`. A request to any other hostname fails before it reaches AWS.